To build custom real-time video sessions in a Flutter mobile app with the partner-built Zoom plugin for Claude, two of the plugin's skills are used in sequence. Work begins with `video-sdk/flutter` and then moves to `zoom-oauth`. The plugin, kept in the anthropics/knowledge-work-plugins GitHub repository, records this order as the skill chain of its Flutter Video Sessions use case.